A support lead at a pet supply store notices that the assistant now believes a customer's dog is a large breed. She asks Kwame, the developer, which conversation introduced that, and he considers building his own log of every note the agent saves. Claude Managed Agents already keeps such a record. Every write to a memory store, the persistent set of files an agent reads and writes under `/mnt/memory/`, is recorded as an immutable version together with the session that made it.

Kwame can therefore trace the change to a specific session. In the Anthropic Python SDK, `client.beta.memory_stores.memory_versions.list(...)` shows the history, and `client.beta.memory_stores.memories.update(...)` corrects the file. Memory stores are part of the Claude Managed Agents public beta, which means the API may change before general availability.